**Q: My app sometimes opens from inside an EHR and sometimes on its own. How does it learn which patient and which user it's dealing with?**

In SMART on FHIR, it requests launch context scopes, and the answers arrive in the token response. The `smart-auth.md` reference in the `fhir-developer` skill of Anthropic's Claude for Healthcare plugin lists them.

When the EHR (electronic health record system) opens the app, the `launch` scope provides EHR launch context and the token response includes `patient` and `encounter`. When the app runs standalone, `launch/patient` provides patient selection and returns `patient`, while `launch/encounter` provides encounter selection and returns `encounter`.

User identity is a separate request. The scopes `openid fhirUser` return an `id_token` that carries a `fhirUser` claim.